**Scope and end of Claude Tag fast mode**

Fast mode in Claude Tag (Team and Enterprise plans), which trades a higher cost per token for faster output, covers only the Slack thread where it was turned on. New threads begin at standard speed. Three events put a fast thread back to standard speed: sending the command below, asking Claude to switch models, or replacement of the thread's session, as when the user restarts it.

```text
@Claude !fast off
```